`ConflictException` is the AWS error that signals a timing gap while a platform onboards an end customer to Enterprise Frontier Safeguards (EFS) for Claude on Amazon Bedrock. It can come back from `aws bedrock put-project-data-retention-storage`, the command that saves the customer's bucket and key on their Bedrock project. In that step the error means that Anthropic's approval hasn't reached AWS yet. The fix is to wait a few minutes and run the same command again.